Tomasz builds tools for a remote improv troupe. He wants the performers to appear on a shared stage without their living rooms showing, and he needs a way to return to the normal meeting when the show ends.

A Zoom App does this with immersive mode, the Zoom Apps SDK Layers API feature that replaces the gallery view with a custom layout. One call starts it and another exits:

```javascript
await zoomSdk.runRenderingContext({
  view: 'immersive',
  defaultCutout: 'person'
});

await zoomSdk.closeRenderingContext();
```

A cutout is the shape in which a participant's video is drawn. The `person` cutout removes backgrounds via AI segmentation, which takes the living rooms out. The Zoom plugin's guide in Anthropic's `knowledge-work-plugins` repository notes that Team uses the person cutout and Presentation uses rectangle. Tomasz runs the first call when the show opens and `closeRenderingContext()` when it finishes.